Omar administers Claude for a bike-parts wholesaler on the Team plan. He expected one on/off switch for Slack, but every workspace and channel page shows its own controls, and he wants to know what in his setup causes that.

In Claude Tag, the product that runs `@Claude` in Slack, a Team organization gets an enable switch and a **Claude Tag version** setting on each workspace and channel page when any of these is true:

* The **Slack** page, a workspace, or a channel is set to **Legacy (disabled)**, the earlier per-user Claude in Slack
* A workspace or channel is set to **New** on its own page
* A channel is switched off on its own page
* A bundle or connector is added directly to a channel

One condition is enough. The **Slack** page then shows **Respond in all channels** instead of **Respond in channels**.